**One request, either a schema or a head start**

Starting Claude's reply for it and letting the model continue is an option that goes away once the same Claude API request defines a JSON schema for the response. The two are incompatible. The schema arrives in `output_config.format`, the field behind JSON outputs, and the technique that it excludes is called message prefilling.